The text editor tool is an Anthropic-provided tool on the Claude API for when Claude needs to read or edit files. Through it, Claude views files, creates files and edits files. The tool is client-side, so Anthropic defines its name and schema while the file operations go through the developer's implementation. Anthropic provides a reference implementation for the text editor tool.